"Eighty-four percent correct" is the line in a developer's status update for a newsroom tool. The tool sends reader letters to the Claude API and labels each as opinion, correction or tip. An editor asks whether 84% is good, and the developer cannot say.

A classification-style eval needs a class-balance check first: count how many cases carry each label. Suppose 80 of every 100 letters in the set are opinion. The majority-class baseline, the score earned by always answering with the most common label, is then 80%.

That baseline belongs in the report alongside the model scores. "84% against a majority-class baseline of 80%" tells the editor that the classifier is four points above a constant guess. The same 84% would read very differently on a set split evenly across the three labels.